**Q: What's the HTML for a checklist in the small-business plugin's house style?**

In Anthropic's small-business plugin, the house artifact style (the shared look for HTML pages that skills produce) builds the checklist as a `<div class="checklist">`. The first child is a `<p class="checklist-progress">` line giving the progress count. After it come `<label>` elements, each wrapping an `<input type="checkbox">` that is `disabled`. Completed items also carry `checked`. The sample in `small-business/shared/artifact-style.md` looks like this:

```html
<div class="checklist">
  <p class="checklist-progress">3 of 9 done</p>
  <label><input type="checkbox" checked disabled> Bank feed reconciled</label>
  <label><input type="checkbox" disabled> Payroll posted</label>
</div>
```

Here "Bank feed reconciled" is finished and "Payroll posted" is still open. On a real page, the count in the progress line is derived from the items and never typed by hand.